**`ANTHROPIC_BASE_URL` and the limits of `HTTP_PROXY`**

`ANTHROPIC_BASE_URL` routes Claude API calls from Claude Code and the Agent SDK to a proxy that can inspect and modify them in plaintext:

```bash
export ANTHROPIC_BASE_URL="http://localhost:8080"
```

The variable applies only to sampling requests for the Claude API. Traffic to other HTTPS services, such as GitHub, npm registries, and internal APIs, is often encrypted end-to-end. `HTTP_PROXY` can route that traffic through a proxy, but the proxy then sees only an opaque TLS tunnel, so it has no way to inject credentials into the requests.